**What kind of value goes where: agent identity settings by type**

Operators of a self-hosted Claude Managed Agents server fill the `agent_identity` settings with URLs, paths, names, and key identifiers. Sorting the settings by value type shows what each one expects. The feature issues signed agent tokens, and setting any of its keys turns it on. Even `agent_identity.actor.enabled` or `agent_identity.direct.audiences` alone has that effect. From then on the server needs an issuer and exactly one place for the signing key.

| Setting | Kind of value | Needed? |
| --- | --- | --- |
| `issuer` | `https://` URL, carried as the `iss` claim | Yes, with no default |
| `key_file` | Path of a PEM private key | One key option |
| `key_secret` | Secret name, without `secret_store.prefix` | One key option |
| `kms_key.key` | ARN for `aws_kms`, or one key version's resource name for `gcp_kms` | One key option, with `kms_key.provider` |
| `published_key_files` | Paths of extra PEM public keys | For key rotation |
| `jwks_uri` | URL of the key set | Only if not hosted under the issuer URL |

Take a secret manager configured with the prefix `cma/`. The value of `key_secret` leaves the prefix off, so it is `signing-key` and not `cma/signing-key`. With `gcp_kms`, the value names one particular version of the key. Choosing `key_secret` rules out `key_file` and `kms_key`, because only one option can be used.

The last two rows share an extra duty: both values must also be given to `export-issuer`. The keys in `published_key_files` arrive at your web host only when you publish the `export-issuer` files again. `jwks_uri` is the key set URL that the issuer's discovery document gives, and it defaults to `<issuer>/.well-known/jwks.json`.